Twenty-nine days, then twenty-eight, then twenty-seven: a developer at a trampoline-park operator watches the certificate on Claude's link to the party-booking server count down and waits for it to refresh itself. The link was deployed with `kubectl apply`.

Waiting is the wrong plan here. Every `kubectl apply` install of a Claude Enterprise MCP tunnel uses the certificate option called your own server certificate, and the check for automatic renewal doesn't apply to that option. The same holds for any other install that chose it.

Under this option, both expiry dates are set by you, and so both jobs are yours:

* Renew the server certificate before its date.
* Replace the certificate authority (CA) of that server certificate before the CA's date.

The tunnel page's 30-day warning never covers the server certificate, so the developer should renew now and set reminders. Requests through the tunnel fail once either credential expires.